`eager_input_streaming: true` is a per-tool setting that makes the Claude API stream a tool's input as it is generated. A tool without it has each input parameter buffered, and the `input_json_delta` events carrying the input arrive in one burst at the end. Where the setting goes depends on the TypeScript SDK version: `@anthropic-ai/sdk` 0.136.0 and later accept it as an option of the beta helper `betaZodTool`, while earlier releases need it spread onto the returned tool.

```typescript
// 0.136.0 and later
const tool = betaZodTool({ name, description, inputSchema, run, eager_input_streaming: true });

// before 0.136.0
const olderTool = { ...betaZodTool({ name, description, inputSchema, run }), eager_input_streaming: true };
```